Organization settings > Capabilities is where voice mode can be turned off for a whole organization on Claude Team and Enterprise plans. An Owner or Primary Owner makes the change. Disabling voice mode, the two-way spoken conversation feature, also turns off voice calls in Claude Code. Dictation, which converts speech to prompt text, and read aloud are not turned off by this setting.